**Q: My draft AI impact assessment from the claude-for-legal plugin has citations marked `[settled]`. I take it I still have to check those before certifying?**

Yes, though at lower priority than the other tiers. In the `aia-generation` skill of Anthropic's `ai-governance-legal` plugin, `[settled]` is one of three tags for citations that come from model knowledge. It marks stable, well-known statutory and regulatory references that are unlikely to have changed. The skill gives two examples: GDPR Art. 22 as a concept, and the existence of Regulation (EU) 2024/1689 as the EU AI Act. Its instruction for this tier reads "Still verify before certifying, but lower priority," so the tag orders your checking and does not excuse it.